A market researcher who works with Claude wants to pull data from the web but has no wish to write collection tools from scratch. A colleague on her team has the opposite interest: he has built a tool of his own and wants to publish it for others.

The Apify plugin, listed in the Claude marketplace at claude.com, addresses both of them. It lets users run ready-made Actors from Apify, or build and publish their own. Actors are Apify's serverless cloud programs for web scraping, automation and data processing. The listing describes Apify as "the largest marketplace of tools for AI", which is the listing's own claim.

The researcher can use the plugin to run an existing Actor, and her colleague can use it to build and publish one. The plugin's marketplace page has an "Add to Claude" button for adding it.